A cloud consultant, Leila, is setting up the desktop app for a client that runs on AWS. Each time she checks whether her settings reach the provider, her file watcher reports activity in a folder she didn't create, and the files are gone before she can open them.

What she is seeing is the `cli-probe/` directory, which Claude Desktop on third-party (3P) keeps within its application-data directory. It holds short-lived AWS credentials files for **Test connection**, the check in the in-app configuration window. They are the same kind of files that a session on Amazon Bedrock or Claude Platform on AWS with in-app AWS sign-in keeps under `ccd-session-secrets/<session-id>/`.

The app creates the files with owner-only permissions and removes them when the test ends, and again at each quit. Leila can run **Test connection** without cleaning up afterward.